Dismissing Claude's question from the `Other` row in Claude Code's vim mode normally involves Escape to reach NORMAL mode and Escape again to cancel. A custom keybinding cuts this to one press that works from either INSERT or NORMAL mode, provided the question is the kind where one option is selected. Multi-select questions and screen reader mode still need Escape, since the custom key has no cancelling effect there. The binding maps a different key to `select:cancel` within the `Select` context.